A Team or Enterprise user who sees no way to share a skill in Claude should check with the organization owner. There are two conditions to look at. At least one sharing toggle has to be enabled by an owner on the "Policy" tab of Organization settings > Plugins & skills. Where the organization uses custom roles, "Share skills with groups" must also be enabled for that user's role. The control that depends on this setup is the skill's "Share" button.